`GET https://api.anthropic.com/v1/compliance/activities` returns Access Transparency events, the records of Anthropic personnel viewing covered content, when filtered with `activity_types[]=anthropic_access`. The request sends the Compliance Access Key in `x-api-key` and sets `anthropic-version: 2026-10-21`. Pagination, the `created_at.gte` and `created_at.lt` filters, and the `has_more`, `first_id`, `last_id` envelope match the rest of the Compliance API Activity Feed.

```bash
curl --fail-with-body -sS -G \
  "https://api.anthropic.com/v1/compliance/activities" \
  --data-urlencode "activity_types[]=anthropic_access" \
  --data-urlencode "limit=50" \
  -H "x-api-key: $ANTHROPIC_COMPLIANCE_ACCESS_KEY" \
  -H "anthropic-version: 2026-10-21"
```